A supervising editor has been burned by AI drafts that describe what a chapter would say and never write it. She asks what guards against that in a long stock report.

Anthropic's initiating-coverage skill (equity-research plugin, anthropics/financial-services repository) addresses it in Task 5, Report Assembly. Claude is told to use its full token budget, because the task is the culmination of all previous work. Three stand-ins are banned by name. In place of "This section would include...", Claude must write the actual section. In place of "Charts would be inserted here...", it must insert the charts. In place of "See financial model for details...", it must extract and include the details. Skipping sections for length and abbreviating to save tokens are also forbidden. The skill's stated aim is a report indistinguishable from JPMorgan or Goldman Sachs research.